Moving a Zoom recording to trash, deleting it for good and bringing it back from trash are separate actions, and each produces its own WebSocket event. In the event reference that ships with the Zoom plugin in Anthropic's knowledge-work-plugins repository, a permanent deletion is reported as `recording.deleted`, a restore out of trash as `recording.recovered`, and a move into trash as `recording.trashed`.